**Before I write any application code, I'd like to test a Workspace membership lookup from my terminal. Can someone give me a curl command for the Claude API?**

This command calls Get Workspace Member, the Claude API endpoint that returns a single user's membership in a Workspace:

```bash
curl https://api.anthropic.com/v1/organizations/workspaces/$WORKSPACE_ID/members/$USER_ID \
    -H 'anthropic-version: 2026-10-21' \
    -H "Authorization: Bearer $ANTHROPIC_API_KEY"
```

Set three shell variables first: `WORKSPACE_ID` for the Workspace's ID, `USER_ID` for the User's ID, and `ANTHROPIC_API_KEY` for your key. The first header, `anthropic-version`, is optional for this endpoint, and the second passes the key as a bearer token. On success you get a 200 response containing a `WorkspaceMember` object in JSON.